A teacher who says "I use OpenSciEd" is treated as a confirmed OpenSciEd (OSE) user even when the lesson they provide carries any curriculum branding, because an explicit statement outranks what the lesson signals. An uploaded lesson can also confirm OSE use through its structural markers. Those markers are references to a Driving Question Board (DQB), Scientists Circle or consensus model activities, and an objective framed as "What are we figuring out?" This detection logic is what the science reference of the `k12-lesson-differentiation` skill, in the anthropics/k12-teacher-skills repository, gives Claude.